**Questions About the Categorization Round in `/claude-api hillclimb`**

*What does the normal loop take for granted?*
The Claude API hill-climbing workflow improves a Claude-powered app against a fixed eval by repeating three moves: analyze failures, apply a change, run the eval. That cycle treats every failure as the fault of the artifact, meaning the thing being edited each round.

*When does that assumption break?*
It weakens once the easy content gaps are closed. A growing share of what still fails then traces to the grader, to the harness that runs the cases, to the way the artifact is organized, or to ordinary variance. More content cannot shift those failures.

*How do I recognize the moment?*
Watch the score on the test split, the cases you score on but do not tune against. If two or three rounds in a row fail to lift it clear of the noise band (the range where score intervals still overlap), even though the changes should have helped, the loop has stalled. Content iteration stops, and one round goes to categorizing.

*Who does the sorting?*
A fresh analyzer subagent does it, with the same isolation as the regular per-round analyzer. It takes every failure left in the train split, the cases read while iterating, and reads each transcript far enough to assign a root cause: artifact gap, grader disagreement, harness / infra, structural, or variance.

*What does that round leave on the record?*
Its `vN/change.md`, the change file in that round's directory, holds the count for each bucket where a content diff would normally go. The user is told how many of the remaining failures are not artifact gaps and what each cluster needs.

*What comes next?*
Each bucket gets its own remedy. Another content round aimed at all the failures together is not the next step.